**A new first entry, and the estimator jumped ahead**

A home-renovation app's planner agent delegated to a cost estimator for months without picking up that agent's revisions. Then a developer inserted a permits helper at the top of the list, applied, and the estimator switched to its newest revision.

The estimator's entry in `subagents.enabled.predefined_agents`, the list of agents that an `anthropic_beta_agent` can delegate to, had no version:

```hcl
{ agent = { id = anthropic_beta_agent.estimator.id } }
```

In the Anthropic Terraform provider, an entry with only an `id` gets the agent's latest version when first applied. It stays on that version when the agent gets a new one. It takes the latest version again whenever its position changes, as when an entry above it is added or removed. `workflows.enabled.predefined_agents` follows the same rules. To hold the estimator still through list edits, give its entry a literal `version`.